**Telling the worker what counts**

An extraction worker reading a clinical note needs to be told what qualifies as each variable it is looking for. In Anthropic's clinical-note-extract skill, published in anthropics/healthcare, that definition is one line long, uses the terms the note itself would use, and cannot be omitted from a schema entry. The key that carries it is `desc`, as in the skill's example for a lung function measurement:

```json
"fev1_pct":    { "desc": "FEV1 as percent of predicted, post-bronchodilator if both reported",
                 "check": {"kind": "range", "min": 5, "max": 150, "unit": "%"} }
```